While a federation rule remains unarchived, the Claude API holds on to the issuer and the service account it points at: neither can be archived. Terraform therefore needs to remove the Workload Identity Federation rule first. With the Anthropic Terraform provider, you get that order by pointing the rule at its dependencies instead of pasting their IDs as text. Write `issuer_id = anthropic_federation_issuer.github.id` for the issuer, and give `target.service_account.service_account_id` a reference in the same style, such as `anthropic_service_account.ci.id`.